Phrases such as "almost gone" and "limited stock" are claims about how much of a product remains, and they must match real data before they appear in a social post. Where the Shopify inventory number does not bear them out, Claude is instructed to leave them out entirely. Anthropic wrote this rule into the Shopify reference of the social-content-engine skill in its small-business plugin.